Midway through long training plans, a marathon coaching app sometimes moves a runner's chat to a newer Claude model and sometimes to an older one. The product lead asks whether one direction is riskier.

As of 2026-09-03, both directions succeed on the Claude API. Direction determines whether the earlier reasoning, stored in replayed `thinking` blocks under preserved thinking, gets used.

- **Upgrade:** Claude Fable 5.1 reads thinking from Claude Opus 5 and Claude Fable 5. The blocks are kept, fed to the model and counted in input tokens, and `input_transformations` is `[]`.
- **Downgrade:** Claude Opus 5 and Claude Fable 5 cannot read Claude Fable 5.1's blocks. The API omits them from that call and does not bill the dropped tokens.

The app should keep its history intact, because Claude Fable 5.1 reads every block again when the chat returns to it.